"Can I get this as a real spreadsheet?" is the top request from users of a craft brewery's inventory app, which so far turns Claude's text tables into comma-separated files by hand-written parsing.

Anthropic's pre-built `xlsx` Agent Skill creates Excel files through the Claude Messages API. Two parameters must appear together: `container` names the Skill, and `tools` enables the code execution tool that all Skills require. The model must be one that supports that tool. In the Python SDK:

```python
response = client.messages.create(
    model="claude-opus-5-6",
    max_tokens=4096,
    container={
        "skills": [{"type": "anthropic", "skill_id": "xlsx", "version": "latest"}]
    },
    messages=[
        {"role": "user", "content": "Create an Excel file for tracking keg inventory"}
    ],
    tools=[{"type": "code_execution_20250825", "name": "code_execution"}],
)
```

`type` and `skill_id` are required, while `version` is optional. The finished workbook is reported as a `file_id`, and the app must fetch it with the Files API.